Choir directors use an app that builds concert programs, and a settings screen lets them pick which stronger model helps with planning. The developer wants to grey out the "show planning notes" switch whenever the notes will be unreadable.

The app relies on the Claude API advisor tool (beta `advisor-tool-2026-03-01`), in which the advisor is the model named inside the tool definition. Twelve advisors return encrypted output as `advisor_redacted_result`:

- Claude Fable 5, 5.1 and 5.2
- Claude Mythos 5, 5.1 and 5.2
- Claude Opus 5, 5.5 and 5.6
- Claude Sonnet 5.5 and 5.6
- Claude Haiku 5.5

For these models the payload is `encrypted_content`, which the app can send back in the conversation history but cannot display, so the switch should be disabled. A plaintext advisor such as Claude Opus 4.8 returns `advisor_result` with a readable `text` field. At runtime, the type of the `advisor_tool_result` block's `content` confirms which case applies.